Breaking spending or usage down by claude.ai Project, or by Project tag, became possible from Anthropic's `ant` command-line tool on 2026-12-10, when 2.19.0 shipped filtering and grouping on both, plus Project tags in the Admin API. Four days later, 2.20.0 (2026-12-14) brought in tags for chats and for sessions. The feature extended in both releases was the usage and cost reports.